**Implied control premium in the initiating-coverage skill's valuation reference**

The valuation-methodologies reference of the initiating-coverage skill (equity-research plugin, Anthropic's anthropics/financial-services repository) derives an implied control premium from two enterprise values (EV). It applies the precedent transaction EV/EBITDA multiple and the trading comps multiple to the same last-twelve-months (LTM) EBITDA of the target, divides the precedent EV by the trading EV, and subtracts 1. Its illustrative example uses LTM EBITDA of $450M:

```
Implied EV (Precedent) = $450M × 13.0x = $5,850M
Implied EV (Trading) = $450M × 11.0x = $4,950M

Implied Control Premium = $5,850M / $4,950M - 1 = 18%
```